**Q: I'm building a Claude Code plugin that bridges to a chat app, and I'd like users to be asked for the setup details when they turn it on. Which manifest key is that?**

Use `channels` in `.claude-plugin/plugin.json`. That key declares the message channels a plugin provides, and a bridge to a chat app is exactly that kind of channel. Once you declare one, Claude Code can prompt for the channel's configuration when the plugin is enabled.

Each entry is bound to one of the plugin's own MCP servers through its required `server` field, which names a key in `mcpServers`. The values to prompt for, such as a bot token, go in the entry's optional `userConfig` object.